**Role, key, and networking checks for Foundry**

The Cognitive Services User role on the Microsoft Foundry resource is what an admin confirms for a Claude for M365 user who signs in keyless, with an Entra ID token, and is denied access. Other Foundry checks cover the resource's networking rules and whether the API key in use belongs to the intended resource. The error behind all three checks is 403 Forbidden, also shown as "Access denied".